Mei administers the Claude API workspaces for a university lab. Students keep setting up, editing and removing environments, and she would like a running history instead of a shared notes file that people forget to fill in.

She can build that history from the Claude API's webhooks, which are in beta. The environment event types are `environment.created`, `environment.updated`, `environment.archived` and `environment.deleted`. Every one includes `environment_id`, the ID of the environment that triggered the event, along with `organization_id` and `workspace_id`. Her plain Python handler appends one line per event, taking the time from the payload's top-level `created_at`:

```python
data = payload["data"]
if data["type"].startswith("environment."):
    print(payload["created_at"], data["workspace_id"],
          data["environment_id"], data["type"])
```

The data lists identifiers only, so the history shows that an environment was updated but not what changed. She ignores the deprecated `id` inside `data`.